# How to switch a Claude Managed Agents agent from high effort to fast mode

Effort level and fast mode are both set inside the `model` object of an agent in Claude Managed Agents (beta, header `managed-agents-2026-04-01`). The steps below use the Python SDK, where `client` is an already configured client.

**Step 1: create the agent with an effort level.** A plain model ID string can't carry settings, so pass an object.

```python
agent = client.beta.agents.create(
    name="Coding Assistant",
    model={"id": "claude-opus-5-6", "effort": "high"},
    system="You are a helpful coding agent.",
)
```

The level string can be `low`, `medium`, `high`, `xhigh` or `max`. An object such as `{"type": "high"}` is accepted too.

**Step 2: pick a model for fast mode.** It must be one that supports fast mode on Claude Managed Agents. Fast mode has premium pricing, so account for that before turning it on.

**Step 3: send the new `model` object.**

```python
updated_agent = client.beta.agents.update(
    agent.id,
    version=agent.version,
    model={"id": "claude-opus-5-5", "speed": "fast"},
)
```

**Step 4: check what the update dropped.** The object just sent replaces the stored one as a whole. Because the `id` changed from `claude-opus-5-6` to `claude-opus-5-5` and `effort` was omitted, the level resets to the default for `claude-opus-5-5`; the earlier `high` doesn't carry over. Had the agent been pinned to an inference geo through `inference_geo`, this request would have cleared that pin as well.

**Step 5: write later `model` updates in full.** An update that sends `{"id": "claude-opus-5-5"}` alone doesn't keep `"speed": "fast"`. It does keep the stored effort level, since `effort` is the single exception to whole-object replacement, and only while the model `id` is unchanged.